Ninety-nine percent is the figure that the Zoom plugin, in Anthropic's knowledge-work-plugins repository, gives for how often a missing Windows message loop explains one failure in Zoom Meeting SDK for Windows apps. The plugin's checklist rules out the JWT token as the cause in those cases. The failure is recognizable because the app gives up after 30 seconds without `onAuthenticationReturn()` ever being called, and the checklist names it the authentication timeout.